# How to let Claude zoom into any of several images

These steps use the Anthropic Python SDK and its beta `@beta_tool` decorator, which builds a tool schema from a function's signature and docstring. They follow the Claude Cookbook zoom-tool recipe of November 22, 2025. A zoom tool returns a magnified crop of a region that Claude names.

1. **Keep two versions of every image.** Pre-resize the copy you send using the `resized_size()` reference implementation, so the pixel coordinates Claude emits match the image you hold 1:1. The recipe's `prepare_image()` helper produces these copies.

```python
originals = images
views = [prepare_image(image) for image in originals]
```

2. **Label each image.** Precede it in the prompt with its index and dimensions, as in `Image {i} ({view.width}x{view.height} pixels):`. Claude uses the label to refer to the image it wants and to work in that image's coordinate space. Also state that coordinates are absolute pixels with the origin at the top-left corner.

3. **Give the tool an optional `image_index`.** The value 0 selects the first image, 1 the second, and so on. The docstring is shortened here.

```python
@beta_tool
def zoom(x1: int, y1: int, x2: int, y2: int, image_index: int = 0) -> list:
    """Zoom into a rectangular region of an image to see it magnified."""
    if not 0 <= image_index < len(originals):
        return [{"type": "text", "text": f"Error: image_index {image_index} is out of range"}]
    return handle_zoom(originals[image_index], views[image_index].size, x1, y1, x2, y2)
```

4. **Crop from the full-resolution original.** `handle_zoom()`, the recipe's cropping helper, cuts from the original and not from the downscaled view. It then scales the crop up to the model's image budget, which gives small elements enough visual tokens to be legible.

5. **Pass a list** to the recipe's wrapper function:

```python
ask_with_zoom_tool([chart_image, other_chart], "Which of the two charts has more categories?")
```